**`SessionStart`, `SessionEnd` and `Setup`**

These three Claude Code hook events, lifecycle points at which user-defined hooks run, frame a session. `SessionStart` fires when a session begins and also when one resumes. `SessionEnd` fires when a session terminates. `Setup` is narrower: it fires when you start Claude Code with `--init-only`, or with `--init` or `--maintenance` in `-p` mode. Its purpose is one-time preparation in CI or scripts.